An administrator-managed settings document can deliver the OpenTelemetry collector that Claude for M365 exports telemetry to; Claude for Government delivers such a document. A collector that arrives this way receives only the content categories the document selects. For example, the text of Claude's chat replies reaches the collector only if the settings document selects it.